Kenji runs a Model Context Protocol (MCP) server for a game studio's asset builds. Besides answering requests, it rebuilds a texture cache on its own schedule, and he wants clients to see how that background chore is going. His plan is to make up an identifier and send status updates under it.

MCP progress notifications do not permit this. In specification version 2026-07-28, a `notifications/progress` message MUST only reference a progress token that meets two conditions: it was provided in an active request, and it is associated with an in-progress operation. A progress token is the `progressToken` value that the client puts in a request's `params._meta`, so an identifier invented by the server fails the first condition. A token left over from a build that already finished is ruled out as well. Kenji's server can report on a build while the client's request for it, sent with a token, is still running.